Adding a `compact_20260112` edit to `context_management.edits` is not enough by itself to get automatic summaries of older context from the Claude Messages API. Because threshold compaction is still in beta, the request also needs a beta header. That requirement is listed for the Messages API and for no other API; Managed Agents, where compaction is always on, does not appear against this header. The value to send is:

```text
compact-2026-01-12
```